Two fields, `allowed_domains` and `blocked_domains`, filter the sites that `web_search` or `web_fetch` can reach in Claude Managed Agents. The first names the only hosts the tool may reach, and the second names hosts it may never reach. Either field goes on the tool's own entry in the `configs` array of `agent_toolset_20260401`, the prebuilt toolset, and it takes effect whatever the environment type. They are mutually exclusive, so one entry never carries both.

```json
{
  "type": "agent_toolset_20260401",
  "configs": [
    { "type": "web_fetch", "name": "web_fetch", "enabled": true, "allowed_domains": ["arxiv.org"] }
  ]
}
```